Claude artifacts can read the linked financial accounts of the person who opens them, on two conditions: that person has Personal Finance and allows Plaid, the network that connects Claude to banks. Any figures in an artifact, including saved ones, are shown to everyone who opens it. Personal Finance is in beta on Pro, Max, and Ultra plans in the US only.